**Our donor data lives in Raiser's Edge NXT, and I also spend hours researching foundations. Can Claude plug into tools like these?**

Yes. Claude for nonprofits, available on the Team and Enterprise plans, connects to nonprofit platforms through the Model Context Protocol (MCP), an open standard. Nonprofit connectors include:

- **Blackbaud** connects to Raiser's Edge NXT for donor records, gift history, events and personalized communications.
- **Candid** searches nonprofits and foundations, with detailed profiles, financials and grant data.
- **Benevity** gives access to a database of validated nonprofits for cause discovery and research.

For your work, Blackbaud covers the donor side and Candid covers the foundation research.